Before a planning meeting, Dmitri, who runs machine-learning operations at a logistics firm, writes down what his group does on Together AI: adapting a model to their own data, running large jobs in bulk, scoring results, and renting groups of graphics processors. He wants to know whether a single Claude plugin reaches that far or stops at chat.

The Together AI Skills plugin, listed in the Claude marketplace at claude.com/marketplace/plugins/togetherai-skills, states its coverage directly. It covers serverless chat completions, image and video generation, fine-tuning, batch inference, evaluations, sandboxes, dedicated endpoints, and GPU clusters on the Together AI platform.

Dmitri can match his list item by item: adapting a model is fine-tuning, bulk jobs are batch inference, scoring results is evaluations, and the rented processors are GPU clusters. All four appear in the plugin's stated coverage.